The server behind Arjun's research assistant has become cluttered. For every action that Claude can take on an outside service, his code holds two pieces: a definition that describes the tool and a function that carries it out. He assumes any outside help could supply the descriptions at most, leaving him to run every call in his own code.

Model Context Protocol (MCP) moves both halves. It shifts the burden of tool definitions and of tool execution from the developer's server to MCP Servers, specialized servers that wrap outside services. Take a GitHub tool such as `get_repos`. Its schema and its function both live in the GitHub MCP Server, and that function is what calls GitHub. Arjun's server becomes an MCP Client: it connects to the MCP Server and continues to exchange messages with Claude.